Claude Code's README, in the anthropics/claude-code repository, states that Anthropic collects feedback when people use the agentic coding tool. That feedback includes usage data, such as whether suggested code was accepted or rejected. It also includes associated conversation data, along with user feedback submitted through the `/bug` command, which reports issues from within Claude Code.